**Q: I've built eval sets before, and I'd expect model-generated test questions to be softballs. Did the Claude Cookbook synthetic data example produce anything tricky?**

A: The sample run did. In the Python recipe "Generate synthetic test data for your prompt template", `claude-sonnet-5-5` wrote a plan for an Acme Corporation support bot template. The plan said a good test question needs information from more than one policy section and has a wrinkle, to check that the bot reads the policies carefully instead of matching keywords.

In the generated case, a customer had bought a Roadrunner Blender on clearance about 3 weeks earlier, and its motor gave off a burning smell. The customer asked for a refund and who pays return shipping. That touches both the returns exception (clearance items cannot be returned) and the warranty, which still covers them if defective.